Subagent delegation on the Claude API hands one self-contained, bulky step to a nested agent loop. The nested loop makes its own tool calls and holds their heavy results, and only a single line comes back to the parent agent. Running the subagent on a cheaper model is optional. Delegation should be skipped whenever the model that makes the decision needs the intermediate context in order to judge well, because a one-line reply does not carry that material to the parent.